**Q: So marketing-monday just runs a few reports and pastes them one after another, right?**

No. The marketing-monday skill in Anthropic's Small Business plugin draws on three inputs, but it merges them into one brief. It chains two other skills from the plugin: `growth-pulse`, which checks whether the growth engine is working, and `review-reputation`, which gathers what customers are saying. It then adds a web-native competitor scan, meaning research on public web sources. The skill's instructions are explicit about the result: "this is not three reports stapled together." Its description calls it the growth twin of the Monday brief.